Sam oversees forty Claude agents across his company and has started a ticket to hand-edit every definition so that each one names where its model requests run.

Claude Managed Agents (beta header `managed-agents-2026-04-01`) suggests a lighter split. He sets `default_inference_geo` in the workspace's `data_residency` block on the Admin API, and every unpinned agent inherits that geography. The per-agent pin, `model.inference_geo` with `"us"` or `"global"`, is reserved for the agents whose residency must never depend on that default.

The difference shows after shipping. Unpinned agents follow the default at the moment each request is served, so a later change reaches their running sessions. A pinned agent keeps its geography and is checked on every turn, which suits a guarantee that has to survive later changes. If its geography is later disallowed, its sessions refuse further turns.